Wen maintains a small library that his team uses to manage its Anthropic organization from scripts. Several quite different failures come back with the same HTTP status, and he wants his handler to tell them apart.

The status alone won't do it. The reference for the Claude API's beta Organization API documents seven error codes that all return HTTP 400:

- `approval_required`
- `human_review_not_available`
- `invalid_tag_value`
- `legal_attestation_required`
- `organization_not_eligible`
- `report_page_too_large`
- `too_many_report_groups`

Each one comes with a `details` object that carries the `error_code`. For a bad tag value, for instance, the object has the type `BetaInvalidTagValueErrorDetails` and holds `error_code: "invalid_tag_value"`. Wen branches on that `error_code` string, giving each of the seven its own case, and treats the 400 status as only the first check.